Once Claude Code can be reached through iMessage, the Mac's owner has to settle who is allowed to message it. The tightest answer limits access to self-chat alone. A second answer approves people through pairing with a code, and a third names permitted contacts on an allowlist using a phone number or an Apple ID. All three options belong to the access control built into the iMessage plugin for Claude Code.